Dana, a freelance consultant, is setting up tooling for a veterinary clinic chain. The clinic's booking server hands out a personal access token, and she needs to know where that token goes in her Terraform file and whether it will appear in plan output.

The place for it is `auth.static_bearer.token_wo` on `anthropic_beta_vault_credential`, the resource in the Anthropic Terraform provider (public beta) for a credential stored in a vault. This argument is a sensitive, write-only String containing the static bearer token to send to the MCP server, such as an API key or personal access token.

```terraform
auth = {
  static_bearer = {
    token_wo       = "bearer_exampletoken"
    mcp_server_url = "https://example-server.modelcontextprotocol.io/sse"
  }
}
```

Write-only means the value is never stored in Terraform state or shown in plan output. Dana needs Terraform 1.11 or later to set it, and to send a new token later she must also change `token_wo_version`.